Rendering only pages 2 through 5 of a PDF as JPEG images at 150 DPI takes one command:

```bash
pdftoppm -jpeg -r 150 -f 2 -l 5 document.pdf page  # Converts only pages 2-5
```

The range is set by `-f 2` for the starting page and `-l 5` for the stopping page, `-r 150` fixes the resolution, and `page` is the prefix of the output file names. Swapping `-jpeg` for `-png` yields PNG files. The docx skill of the resume-generator demo in anthropics/claude-agent-sdk-demos documents these `pdftoppm` options.